# Go/no-go checklist before deploying a replacement MCP tunnel install

Work through this list before you run any setup command. It applies to a Claude Enterprise MCP tunnel whose certificate option you are changing, which means deploying a second install with the new option and retiring the first, currently running install.

- [ ] **No CA replacement is in progress.** If you started replacing a certificate authority (CA) on this tunnel, finish that work first.
- [ ] **The tunnel clients are counted.** Add up pods and hosts over every install. A total above three can get one refused.
- [ ] **Fewer than two added hosts remain.** Where two added Docker Compose hosts exist, one comes out now.
- [ ] **Helm has room for the new install.** If three tunnel clients are already running, reduce `gateway.replicaCount` on one install and apply the change before you go further.
- [ ] **The second install has its own name.** Pick another install name, and put it in each step and command that concerns the second install.
- [ ] **The working directory is new.** Reusing the first install's directory risks overwriting its files.
- [ ] **Early removal is decided.** Answer three questions:
  1. Does the second install need a CA that the tunnel lacks so far?
  2. Is the tunnel's second CA in use by another install?
  3. Is the first install's CA unshared, apart from added hosts?

Three yes answers mean that the first install goes now. Remove its added hosts, then remove the first install itself, and set up the second install afterwards. A single no means that you skip early removal and leave the first install running while you set up the second.